**How to Publish a Skill Alongside an MCP Server**

An MCP server gives Claude access to a service, and a skill is a folder of instructions that teaches Claude a workflow. The "Distribution and sharing" chapter of Anthropic's "The Complete Guide to Building Skills for Claude" argues that skills make an MCP integration more complete. As users compare connectors, the guide says, those with skills offer a faster path to value and an edge over MCP-only alternatives. It recommends three publishing steps.

**Step 1: Host on GitHub.** Create a public repo with a clear README that contains installation instructions, and add example usage with screenshots. This README is written for human visitors. Keep it separate from the skill folder, which should not contain a README.md.

**Step 2: Document the skill in the MCP repo.** Add a section to the MCP documentation that links to the skill, explains the value of using both together, and gives a quick-start guide.

**Step 3: Create an installation guide.** Anthropic's template has four parts, with placeholders for the service and company names:

```markdown
## Installing the [Your Service] skill
1. Download the skill:
- Clone repo: `git clone https://github.com/yourcompany/skills`
- Or download ZIP from Releases
2. Install in Claude:
- Open Claude.ai > Settings > skills
- Click "Upload skill"
- Select the skill folder (zipped)
3. Enable the skill:
- Toggle on the [Your Service] skill
- Ensure your MCP server is connected
4. Test:
- Ask Claude: "Set up a new project in [Your Service]"
```

The template's third part makes two checks: the skill is toggled on, and the MCP server is connected.